**I've run marketing teams for years and always rethink channel mix and budget at the monthly review. Does Anthropic's Marketing plugin recommend the same?**

Its optimization cadence puts that work at a longer interval. The performance-report skill in the Marketing plugin reserves the strategic review of channel mix, budget allocation and targeting strategy for each quarter. The monthly slot has a different job: a full performance review that identifies new optimization opportunities and updates forecasts. So the skill still expects a thorough look at results every month, but the broader questions about which channels to use, how to divide the budget and whom to target are scheduled quarterly.